`python orchestration_mode.py` plus a quoted task starts the Claude API's Python orchestration mode example, a lead agent that delegates to parallel subagents. For a codebase review, run it from the repository root:

```bash
python orchestration_mode.py "Review this repository for flaky tests and propose fixes."
```

The directory you launch from is where the agents work. They have a bash tool with no sandbox, and several of them run at once, so both the directory and the environment should be ones you are comfortable exposing.